A transcription company arranged some time ago for zero data retention (ZDR) on its Anthropic organization. Now it is launching a product that turns doctors' dictation into patient notes, and the lead developer expects to add the US healthcare configuration to the same organization.

On Claude Models on Google Cloud (Anthropic managed), the Anthropic-run Claude API accessed through a Google Cloud project, that configuration is called HIPAA readiness. Enabling it in the Claude Console requires an organization without ZDR, which rules out the existing one.

The route is to set up a separate organization in another Google Cloud project and enable HIPAA readiness there. This second organization needs active negotiated pricing with Anthropic as well. The medical dictation product then runs through the new project, and an administrator opens the Claude Console with `roles/claude.admin` to enable the setting.